**Did directory sync go away with a removed identity provider connection?**

Removing an identity provider connection from a parent organization also removes the settings that referenced it, and a directory sync connection may be removed at the same time. The Claude Compliance API answers the question with a true-or-false value, `directory_removed`. The same record names the connection by its ID (`idp_connection_id`, for example "idpc_01Ab...") and by the display name it had when it was deleted (`display_name`). All three fields belong to the `org_idp_connection_deleted` activity, listed by GET `/v1/compliance/activities`.